An intern who spent the summer on a podcast-ad scripting tool is handing a borrowed laptop back. It holds several Claude sign-ins, and he wants none of them left behind.

The `ant` CLI offers three ways to sign out, and they differ in reach:

```bash
ant auth logout                  # the active profile
ant auth logout --profile admin  # one named profile
ant auth logout --all            # every profile
```

The plain form removes the stored credentials of the active profile only, and that profile keeps its organization and workspace. With `--profile` and a name, the CLI revokes that profile's tokens on the server and deletes its credential. With `--all`, it revokes the tokens on the server and removes every profile and credential, organization and workspace settings included.

The intern needs `ant auth logout --all`, since the other two forms each deal with one profile.